# Tracing exercise: five tokens against one `match` block

In Workload Identity Federation (WIF), a federation rule's `match` block determines whether Anthropic accepts an incoming JWT. Every populated matcher has to pass. Consider this block:

```json
{
  "subject_prefix": "svc:reports-*",
  "audience": "reports-federation",
  "claims": { "env": "prod" }
}
```

| Token | `sub` | `aud` | `env` | Result |
| --- | --- | --- | --- | --- |
| A | `svc:reports-daily` | `"reports-federation"` | `"prod"` | Match |
| B | `svc:Reports-daily` | `"reports-federation"` | `"prod"` | No match |
| C | `svc:reports-weekly` | `["other", "reports-federation"]` | `"prod"` | Match |
| D | `svc:reports-daily` | `"reports-federation-v2"` | `"prod"` | No match |
| E | `svc:reports-daily` | `"reports-federation"` | `"staging"` | No match |

Token A passes because the trailing `*` turns `subject_prefix` into a prefix match on `sub`. Token B fails on its capital `R`, since the comparison is case-sensitive. With the `*` removed, the matcher would demand that `sub` equal `svc:reports-` exactly, and all five tokens would fail.

Token C shows the array rule for `audience`: one element matching exactly is enough. Token D fails because `audience` requires that exact string, and a longer value is a different string.

Token E satisfies two matchers and misses the third. `claims` maps top-level claim names to required exact string values. Had `env` been nested in another object, or been a number, boolean, list or map, the rule would need a `condition` in Common Expression Language (CEL).

Now delete `subject_prefix` and `claims`. The remaining `audience`-only block is rejected, as an empty block would be. Anthropic requires at least one of `subject_prefix`, `claims` or `condition`, which guards against a rule that accepts every token from an issuer.